**Retiring a session without losing its work**

To shut a session down for good and still keep what it produced, secure the files before the irreversible step. For a paused agent on a self-hosted Claude Managed Agents server, that means finishing every sandbox stop step and then taking a copy of the files, because `/workspace` may not survive what follows. Check who set the pause, too: during an administrator's pause, the built-in roles let nobody except an administrator proceed. Only then archive the session.